Two weeks and 3-4 weeks were the build times for two Claude-based tools in one Anthropic case study. The longer project, an agent that maintains documentation, came in under the typical 7-8 weeks, and its duration reflected the complexity of codebase analysis and git operations. The shorter one took an AI assistant from prototype to production; integrating the Claude API was straightforward, so most of the effort went to prompt engineering and context pipeline design. Both tools were built by Mintlify, the developer documentation platform.